**Get Deployment Run (Claude API, beta)**

Get Deployment Run is a beta endpoint of the Claude API for Managed Agents. It retrieves one deployment run, which is the record of a single deployment execution. The request uses the HTTP method GET, and the run's identifier goes at the end of the path:

```
GET /v1/deployment_runs/{deployment_run_id}
```

Each call names exactly one run and returns that run's record.